A generic HTTP library that retries every 5xx will loop pointlessly on one Compliance API delete failure. When `DELETE /v1/compliance/apps/projects/{project_id}` targets a project in the new projects experience, or `DELETE /v1/compliance/apps/chats/files/{claude_file_id}` targets one of its files, the 503 can say "Anthropic cannot establish where an organization's data is stored, so nothing was deleted." No retry changes that answer, and the `x-should-retry` header on it is never `true`. Suppress retries when the error code is `organization_data_location_unknown`.